"Installed by default" is a publishing option for Claude Cowork plugins in an organization's private marketplace, which is an admin-managed catalog of company-approved plugins. Under this option the plugin is already installed for everyone, so nobody has to go and add it. People keep the ability to turn it off, which separates it from the "Required" option, where the plugin stays on.